# How to prepare to accept the Platform Zero Data Retention terms on Claude Platform

A company that offers zero data retention (ZDR) to its own customers, called end customers, accepts the **Platform Zero Data Retention terms** under **Programs** in Anthropic's Verification Portal. The eligibility check that goes with the terms applies to certain models, and on those models, end customers who aren't eligible must stay on standard data retention. Work through these steps before anyone accepts.

1. **Find out whether you have Legacy ZDR.** You need it if you separate traffic by workspace. Open the Data retention page in the Claude Console (platform.claude.com/data-controls/retention) and look at the setting of a new workspace.
2. **Ask for Legacy ZDR if it's missing.** An organization without it has standard data retention on its workspaces, and accepting the terms alone leaves that as it is. Talk to your Anthropic account team about getting Legacy ZDR before you separate eligible traffic from other traffic.
3. **Pick the organization that accepts.** When your organizations are linked in the portal, one acceptance is enough, and it happens in an organization that's on the Claude API. It extends to each linked organization that is set to **Customer use** and isn't HIPAA-ready. If a linked organization is on a cloud platform, have your account team check its **Customer use** setting.
4. **Pick the person who accepts.** This person must be an admin of each linked organization. The admin requirement doesn't extend to linked organizations on Claude Platform on AWS, Claude Models on Google Cloud (Anthropic managed), or Microsoft Foundry.

Timing matters for the acceptance itself, because accepting too early can give ZDR to end customers who aren't eligible. Understand how you will separate eligible traffic first.